A developer who packages a local MCP server as an MCPB bundle gets no sandbox from the format. There is no `permissions` block to fill in within the manifest, no platform-enforced limit on which parts of the filesystem the server touches, and no platform-enforced network allowlist. Anthropic states this in `local-security.md`, the hardening guide that ships among the reference files of the `build-mcpb` skill. That skill belongs to the `mcp-server-dev` plugin, published in the `anthropics/claude-plugins-official` repository on GitHub.